`build-zoom-meeting-sdk-app` is a reference skill for the Zoom Meeting SDK. It lives at `partner-built/zoom-plugin/skills/meeting-sdk/SKILL.md` in the partner-built Zoom plugin within Anthropic's GitHub repository anthropics/knowledge-work-plugins, and it is invoked as `/build-zoom-meeting-sdk-app`. Its description says it is meant for use after a request has been routed to a meeting-embed workflow. At that point it covers implementing real Zoom meeting joins, platform-specific SDK behavior, auth and join flows, waiting room issues, and meeting bot patterns.